**Wiring preserved-thinking checks into CI: what do the exit codes mean?**

Treat any non-zero exit as the signal. Both scripts look for history edits that invalidate thinking blocks on Claude API models with preserved thinking, such as Claude Fable 5.1.

`drop_block_probe.py`, which replays captured requests against the API, exits 0 when there is no break, 1 when a conversation was inconclusive, and 2 when at least one conversation broke. These codes are not ordered by severity, so don't read them as a scale.

`prefix_diff.py`, which compares consecutive requests that your harness sent, exits 1 on any mismatch or chain break. A 1 therefore means different things from the two scripts: the probe reached no verdict for a conversation, while the diff found a problem.